# Decision Guide: Can This Claude Tool Call Be Async?

An async call in the Claude API is one that your application first answers with `status: "running"` and finishes later with another `tool_result`. On a model that supports async tools, work through these questions before you design around it.

**Is the tool a custom tool?** Only custom tools qualify. Server tools, tools of the MCP connector, and the wait tool (the tool Claude calls to wait for a result) are all excluded. So are Anthropic-schema client tools, such as bash, text editor, memory and computer use.

**Does the slow work go through the bash tool or another Anthropic-schema client tool?** Those calls can't run async, so give the agent a custom tool for the slow commands. A test suite that takes minutes could become a custom `run_tests` tool.

**Who made the call?** If Claude's code issued it through programmatic tool calling, it can't be async.

**Does the request still define the tool?** A call whose tool has been dropped from the request doesn't qualify.

**Will the result contain `tool_reference` blocks?** Such a call can't be async. Wait for the tool to finish and send those blocks in one final result as the call's first result.

If the call passes every check, opt in on the first result. Wording doesn't do that: a first result with no `status` is final whatever its `content` says, and the call then accepts nothing more.

If the call fails a check but your application runs the tool, answer once the work is done. That first result may carry `completed` or `failed`, and the call has no need for the wait tool.